Because a skill can direct Claude to run code, and because the MCP server that supplies a skill can alter it at any time, Anthropic advises relying on trusted servers only. Its wording is: "A server can change its skills at any time, and a skill can direct Claude to run code, so use servers you trust." The warning appears in the November 24, 2026 changelog entry for the Skills over MCP beta.